**Adding a custom entry to the Claude Code `/model` picker**

The list shown by the `/model` command in Claude Code can hold an entry of the user's own. Release 2.1.78 made this possible on March 17, 2026. The display name and description of the entry are optional, and they come from `ANTHROPIC_CUSTOM_MODEL_OPTION_NAME` and `ANTHROPIC_CUSTOM_MODEL_OPTION_DESCRIPTION`. The entry itself is created by the base environment variable, `ANTHROPIC_CUSTOM_MODEL_OPTION`.